**Q: My main agent farms work out to several subagents in parallel. How can my app tell when each one begins and ends?**

The Claude Agent SDK has a pair of hooks for this. `SubagentStart` fires when a subagent spawns, and `SubagentStop` fires when a subagent completes. Hooks are callbacks that run at specific points in the agent loop, and a subagent is an agent that handles a subtask and returns only its final response to the main agent.

The usual purpose of these two events is tracking and aggregating the results of parallel tasks. They are separate from the plain `Stop` hook, which fires when the agent finishes. `SubagentStart` and `SubagentStop` are supported in both the Python and TypeScript SDKs.